**Can I watch a subagent's text appear live in Claude Managed Agents?**

*I have token-by-token previews working for the main session. Is there a separate mechanism for subagents?*

The mechanism is the same, applied to a different endpoint. In a Managed Agents (beta) multiagent session, each subagent runs in its own thread, and every thread's stream accepts the `event_deltas[]` parameter that the session-level stream accepts. Open the subagent's thread stream and opt in:

```
GET /v1/sessions/{sid}/threads/{tid}/stream?event_deltas%5B%5D=agent.message
```

Here `{sid}` is the session id and `{tid}` is the subagent's thread id. The `%5B%5D` is the URL-encoded `[]`. With that connection open, you see the subagent's text as the model generates it. Only plain assistant text is previewed, so a reply addressed to the coordinator won't appear as deltas.